**Q: My team has Claude for Work, and I also build on the Anthropic API. I assumed that Anthropic Interviewer came with those too. Where do I find it?**

You won't find it in either product. Anthropic Interviewer, the Claude-powered research survey tool that conducts user research interviews automatically, is not currently available for Anthropic's commercial products, and both Claude for Work and the Anthropic API fall into that group.

The tool runs on three plans: Claude Free, Claude Pro and Claude Max. A paid plan is therefore not the dividing line, since Free is included alongside Pro and Max while the commercial products are currently left out.